**Organization settings > Tunnels** is the place in claude.ai from which an MCP tunnel's page is opened in Claude Enterprise. Its address is https://claude.ai/admin-settings/tunnels. An Owner or Primary Owner opens the page. During the correction of a wrong tunnel domain or ID, that person goes to the page of the correct tunnel and reads the domain and ID that the install should be using.